The `<Version>` element of a Claude Office add-in manifest is the part to edit when a re-upload is accepted but nothing changes. Microsoft 365 caches manifests by ID and version, so a file with the same pair has no effect. Anthropic's claude-for-msft-365-install plugin gives the fix: raise the fourth segment of the version, for example from `1.0.0.9` to `1.0.0.10`, and then re-validate.

```bash
npx --yes office-addin-manifest validate manifest.xml
```